An IT administrator at a plant is reviewing the Claude for Manufacturing plugin and asks whether its skills change records in company systems. The plugin's shared file `command-center.md` was written to settle that question. Skills had each been inventing their own summary page and the same contradiction, with phrases such as "updates open corrective actions," "updates the maintenance panel," and "attaches the NCR and the 8D" (two quality records). Read literally, those phrases describe writes into an external system. The plugin's binding rule in `artifact-style.md` says otherwise: Microsoft 365 is read-only by default, and no skill may assume it can post a message or write a file back. Both statements cannot be true. The file rules that the read-only rule wins, because it is the platform constraint rather than a preference.